"Which one do we pick?" asks a developer planning a home-renovation agent on the Claude API. A project lasts months, single sessions run for hours, and each session pulls many price and stock lookups. She has read about context editing, compaction and memory and assumes they compete.

They address separate problems, and many long-running agents use all three:

- **Context editing** prunes stale turns. Tile prices fetched hours ago are cleared at configurable thresholds, without a summary.
- **Compaction** summarizes earlier context into a compaction block, server-side, when a session nears the context window limit. Correct handling of `response.content` is critical here.
- **Memory** provides cross-session persistence. Claude writes the chosen kitchen layout to a file in a memory directory and reads it next week.

Editing and compaction act within a session, and memory spans sessions.